**Unpushed work and self-hosted runner replacement**

Work that a session hasn't pushed can be lost when its self-hosted runner is stopped or replaced, because either action interrupts the session. Administrators face this when readying an environment for Claude Code's self-hosted Agent Proxy (public beta), since runners must be updated before the first Agent Proxy key is issued. The order is to prepare the runners, then update Claude Code, and finally deal with whatever is still running: on-demand runners are stopped, and other running runners are replaced.